An app built on the Zoom Video SDK for Web can read which languages are in use and what the most recent text is straight from the transcription client. For languages, the transcription guide in the Zoom plugin for Claude calls `getCurrentTranscriptionLanguage()` and `getCurrentTranslationLanguage()`. For the newest transcribed and translated text, it calls `getLatestTranscription()` and `getLatestTranslation()`.

```javascript
const transcriptionClient = client.getLiveTranscriptionClient();

const transcriptionLang = transcriptionClient.getCurrentTranscriptionLanguage();
console.log('Transcription language:', transcriptionLang);

const latestTranslation = transcriptionClient.getLatestTranslation();
console.log('Latest translation:', latestTranslation);
```